**Q: I'm poking around Anthropic's knowledge-work-plugins repo on GitHub. Is there anything in there that covers Zoom's Cobrowse SDK?**

Yes. The repository holds a partner-built Zoom plugin under `partner-built/zoom-plugin`, a Claude plugin for planning, building and debugging Zoom integrations. One of its skills is `cobrowse-sdk`, and that skill includes an API reference at `skills/cobrowse-sdk/references/api-official.md`.

The file documents four parts of the Zoom Cobrowse SDK: how to initialize it, which config options it accepts, which methods it offers (`startSession()`, `endSession()`, `pause()`, `resume()`), and which events it emits (`sessionStarted`, `agentJoined`, `agentLeft`, `sessionEnded`, `error`). It also links to Zoom's SDK reference at https://developers.zoom.us/docs/cobrowse-sdk/sdk-reference/.